Chen, a backend engineer, deleted the `~/.claude/` folder on Friday after uninstalling the Claude Code command-line tool. On Monday the folder was back, and deleting it again only lasted until he used his editor.

The terminal program is not the only part of Claude Code that writes there. The VS Code extension, the JetBrains plugin, and the Desktop app all write to `~/.claude/`. If any one of them is still installed, the directory is recreated the next time it runs.

Removing Claude Code completely therefore depends on order. Chen first uninstalls the VS Code extension, the JetBrains plugin, and the Desktop app. Only then does he delete the user configuration files, on macOS, Linux, or WSL with:

```bash
rm -rf ~/.claude
rm ~/.claude.json
```

Removing configuration files erases all settings, allowed tools, MCP server configurations, and session history.